**Building your own skill in Claude Code**

Users who want a skill beyond the ones bundled with the Claude Code CLI can write one themselves. The step is to add a single named file inside the directory `.claude/skills/<name>/`, where `<name>` stands for the name of the new skill. That file is called `SKILL.md`, so its full path has this form:

```
.claude/skills/<name>/SKILL.md
```